# Code review: a prompt retry in a Claude Code mod

This JavaScript draft tries to resend a prompt after the user interrupts a turn in Claude Code. `$` is the mods API, and the author placed everything inside the mod's `register` function.

```javascript
let pendingText = null
async function submitPrompt($, text) {
  try {
    await $.prompt.submit({ text })
  } catch (error) {
    pendingText = text
  }
}
on('turn.complete', async ($, e, next) => {
  if (pendingText !== null) await submitPrompt($, pendingText)
  return next(e)
})
```

**Placement.** Validation refuses `$` passed to a function declared inside `register`. Move `submitPrompt` and `pendingText` above it, and leave only the hook inside.

**The refusal is missed.** A refused `$.prompt.submit` doesn't reject. It resolves with `{ drop: '<reason>' }` and queues no prompt, so the `catch` never sees it. `$.command.run` is the one that rejects, with an error message ending in the reason, and for that call catching and testing the message is correct.

**Every error is retried.** Only two strings justify a retry:

```javascript
async function submitPrompt($, text) {
  let reason
  try {
    const result = await $.prompt.submit({ text })
    reason = result?.drop ?? ''
  } catch (error) {
    reason = String(error?.message ?? error)
  }
  if (reason.includes('the session was stopped and nobody has sent input since') ||
      reason.includes('was removed from the queue before it ran')) {
    pendingText = text
  }
}
```

**The hook blocks.** `$.prompt.submit` waits for an idle session and resolves only when the new turn starts, so it shouldn't be awaited in a handler that runs while Claude is working. Here the `await` would keep the hook open until the new turn begins.

**The text can go out twice.** Copy it and reset the variable before retrying:

```javascript
on('turn.complete', async ($, e, next) => {
  if (pendingText !== null) {
    const text = pendingText
    pendingText = null
    submitPrompt($, text)
  }
  return next(e)
})
```